At most one copy of a compromised Claude Enterprise MCP tunnel's stored credentials is meant to survive the cleanup. Every other backup is on the deletion list and is deleted when no install uses the certificate authority (CA). A CA that you deployed yourself is on the list as well. The surviving copy exists only if your security team needs evidence: you make it first, put it in encrypted offline storage, and keep it. That is the evidence copy.